**One request per document: nothing to save**

Imagine a job that sends each of many different reports to Claude exactly once, with no shared context between calls. Every call is effectively a first request, charged at full cost, and no later call reuses its content. Now imagine one report queried many times: from the second request on, the part served from cache is cheaper, at a read price set per model, while the uncached part is not reduced. Only this second pattern benefits from prompt caching on the Claude API.